**The data retention requirement of a Covered Model**

The data retention requirement attached to Covered Models, a group of Claude models that includes Claude Opus 5.6, has to be met before you call such a model on Amazon Bedrock's `bedrock-runtime` endpoint. It calls for 30-day retention unless you qualify for zero data retention. Until Anthropic or AWS confirms that qualification for your account, Claude Opus 5.6 runs only in a mode that retains prompts and responses, such as `aws_review`. In AWS GovCloud (US), the model is offered only with zero data retention, to customers eligible for Enterprise Frontier Safeguards.